# Worked example: a finance reporting assistant built from Claude Cookbook recipes

Priya's team wants an internal assistant that produces portfolio reports. She maps each requirement to a recipe in the Claude Cookbook (platform.claude.com/cookbook).

**Producing spreadsheets, slides, and PDFs.** Skills extend Claude with specialized capabilities. Priya begins with "Introduction to Claude Skills," which uses Claude's Excel, PowerPoint, and PDF skills to create documents, analyze data, and automate workflows. She then reads "Claude Skills for financial applications," where the same three skills build financial dashboards and portfolio analytics. Her team also has its own month-end routine, so she adds "Building custom Skills for Claude," which covers creating, deploying, and managing custom skills for specialized organizational workflows. All three recipes are dated October 2025.

**Reading dense charts.** Some inputs are images of charts with tiny labels. The November 2025 recipe "Giving Claude a zoom tool for reading fine image detail" fits this case, because its tool crops one region of an image and magnifies it. The recipe targets charts, documents, and diagrams.

**Designing the web page for the reports.** Priya wants an interface that doesn't look generic. "Prompting for frontend aesthetics" (October 2025) is a guide to prompting Claude for distinctive, polished frontend designs.

**Tracking spend.** Her manager asks what the assistant costs to run. The "Usage & cost Admin API cookbook" (August 2025) shows how to retrieve Claude API usage and cost data programmatically through the Admin API and how to analyze it.